Jun runs a machine-parts workshop that has just changed its logo. He repeats the same supplier task every week, and his company's main system has no official link to Claude. He wants the assistant adjusted to fit all three.

Anthropic's Small Business plugin has a Setup & building group of five skills: smb-onboard, smb-router, brand-style, build-agent and build-connector. Jun can customize the plugin with three plain phrases. "Update my brand" puts his colors and logo on every page, from one link. "Automate this" turns a task he repeats into a named skill. "Connect to my ERP" connects a tool that has no official connector, a connector being the link between Claude and an outside tool.